A fintech's tooling engineer wants transcripts of the work staff do with Claude on their own laptops, from coding to spreadsheets. His draft plan is a script on each machine that copies whatever logs it can find.

For Claude Enterprise organizations, the Compliance API local session endpoints provide these transcripts. A local session is one that runs on a user's machine. The endpoints cover sessions in:

- Cowork
- Claude Code
- Claude Science
- Claude for Microsoft 365
- the Claude add-ins for Google Docs, Google Sheets, and Google Slides
- Claude in Chrome

One condition shapes what he gets: transcripts are captured while users are signed in with their Claude Enterprise account. He calls the endpoints, which sit under `/v1/compliance/*`, with a Compliance Access Key carrying the relevant scope. These requests count only against the shared limit of 600 requests per minute for each parent organization.